`/theme` in Claude Code has let users create named custom themes and switch between them since version 2.1.118. Themes can also be hand-edited as JSON files in `~/.claude/themes/`. Plugins are a further route: a plugin can ship themes by way of a `themes/` directory. All of these options were added in the same release.